Participants in the "Ship Your First Managed Agent" workshop who want to adjust the agents' behaviour once a part has passed ask Claude Code, since they do not edit files by hand. Changing the commander's instructions (Part 1) means editing `prompts/commander.md`. An investigator's briefing and what it returns (Part 2) are set in `prompts/investigator.md`. The team's existing knowledge (Part 3) sits in `memory-seed/*.md`, and the required content and appearance of the postmortem (Part 4) are defined in `skills/postmortem-report/SKILL.md`. The workshop's CLAUDE.md calls these "Optional changes".